**Questions from a new teammate about dated beta strings in the Claude API**

*Why do values like `mcp-tunnels-2026-06-22` and `agent-memory-2026-07-22` end in numbers?*

Those are beta feature names, the strings sent in the `anthropic-beta` header or in an SDK's `betas` parameter to reach experimental features. They usually take the form `feature-name-YYYY-MM-DD`: words for the feature, then year, month and day.

*What happened on that day?*

The beta was released. The suffix of `context-management-2025-06-27`, the context editing beta, points to a release on June 27, 2025, and `mcp-tunnels-2026-06-22` points to June 22, 2026.

*Could our client validate names against that pattern?*

A strict check is risky, because the pattern is typical and not guaranteed. Fitting the pattern also does not make a name real. The standard to meet is the exact name documented for the feature.

*What comes back when a name is wrong?*

The Claude API returns status `400`. The body's top level has `type` set to `"error"`, an `error` object and a `request_id`. Inside `error` are a `type` of `invalid_request_error` and a `message`:

```json
{
  "type": "error",
  "error": {
    "type": "invalid_request_error",
    "message": "Unexpected value(s) `invalid-beta-name` for the `anthropic-beta` header. Please consult our documentation at platform.claude.com/docs or try again without the header."
  },
  "request_id": "req_011CcnGfC9fELffo2EALu4Wd"
}
```

*Does that response prove a typo?*

No. An organization that lacks access to a correctly named beta receives the same error.